The status line in Claude Code is a customizable bar at the bottom of the interface. It runs any shell script you configure. Claude Code passes the script JSON session data on stdin, and whatever the script prints is what appears in the bar. Because you write the script, you decide the content: context usage, costs, git status, or anything else you want to track while a session runs.